`anthropic-beta: ce-connectors-2026-09-16` is the beta header that every call to the List Connector RBAC Roles endpoint has to carry. The endpoint, `GET /v1/organizations/connectors/{connector_id}/rbac_roles`, is part of the Claude Connectors API, in beta for Claude Enterprise organizations only. When the header is missing, the response is `404`, the same as for an endpoint that does not exist.

```bash
-H 'anthropic-beta: ce-connectors-2026-09-16'
```